**I've got the app open in two browser tabs. Will only one of them get a listener's alert, or do I need to pick a recipient somewhere?**

Every connected WebSocket client gets it, and there is no recipient to choose. In the email-agent demo (anthropics/claude-agent-sdk-demos, TypeScript), listeners are event-driven scripts that can raise notifications, and the listeners design delivers them through `EmailSyncService.broadcastNotification`. The service keeps its connections in `this.clients`, a `WebSocket[]`, and the method loops over all of them, sending the notification as a JSON string:

```typescript
private broadcastNotification(notification: any) {
  for (const client of this.clients) {
    client.send(JSON.stringify(notification));
  }
}
```

This is the method behind the callback passed to `ListenersManager`, so a handler's `context.notify(...)` call ends up on each socket in that array.